`JoinButton_Click` is the join button handler in the WPF example of the Zoom plugin's SDK wrappers guide (anthropics/knowledge-work-plugins). It calls `Initialize` on the `ZoomSDKManager` C++/CLI wrapper, held in `_sdk`, with the path to the SDK's DLL folder. `JoinSession` runs only when that call returns true, and its token comes from a JWT token text box.

```csharp
private void JoinButton_Click(object sender, RoutedEventArgs e)
{
    bool initialized = _sdk.Initialize(@".\sdk\x64\bin");
    if (initialized)
    {
        _sdk.JoinSession(
            sessionName: SessionNameTextBox.Text,
            token: JwtTokenTextBox.Text,
            userName: UserNameTextBox.Text
        );
    }
}
```